Hook authors usually don't need to edit a Claude Code `PreToolUse` hook just because auto mode rejected the input it rewrote with `updatedInput`. Claude is able to send the modified call a second time, which gives the server a chance to review it. The exception is a reply from Claude saying that auto mode couldn't check the call. This recovery follows denials containing "a hook changed this call's input after auto mode reviewed it", text shown in interactive terminal and VS Code sessions connected directly to the Anthropic API.